# A conversation about plugging a new harness into hillclimb reports

A newer engineer asked a colleague how their eval harness could produce a hillclimb report under state schema v2.

**Newer engineer:** Does the renderer need to understand my directory layout?

**Colleague:** No. Reading the run directory is the adapter's job, whatever it looks like. The renderer builds `report.html`, and `state.json` is the one thing passed between the two.

**Newer engineer:** My `results.jsonl` calls the identifier `case_id`. Should I rename it?

**Colleague:** Leave it. The built-in `adapter.load()` is forgiving, and `case_id` works as well as `prompt_id` or `id`. It also copes when `_state.json` has no `metrics`, deriving them from the union of `grade` keys.

**Newer engineer:** But I thought `metrics` was required.

**Colleague:** It is required in what the adapter emits. The schema describes output, not the input on disk. The finished `state.json` must have `metrics`, a `Metric[]` stating what examples are graded on; `variants`, a `Variant[]` that begins with the baseline; and `examples`, an `Example[]` covering every row in the eval set.

**Newer engineer:** We care about token counts more than web searches. Can I change which runtime fields show?

**Colleague:** Set `perf_fields`, an optional `PerfField[]`. When it is missing, the renderer falls back to a default set. The built-in adapter passes it through from `.claude/hillclimb/<flow>/_state.json`, so you can write this there:

```json
{ "perf_fields": [{ "id": "in_tokens" }, { "id": "out_tokens" }] }
```

**Newer engineer:** And our grading rubric?

**Colleague:** The optional `metrics_md` field holds it as one free-text markdown string.